`/invention-intake`, a skill in the ip-legal plugin of Anthropic's claude-for-legal GitHub repository, gives an invention disclosure one of three bottom-line verdicts: PURSUE (a prior-art search and attorney review are warranted), INVESTIGATE (a specific open item needs more information) or DECLINE. Its closing notice for non-lawyers addresses the first two. After a PURSUE or INVESTIGATE result, the notice says, the user's next step is to share the screen memo and the underlying disclosure with patent counsel, and it is not to file or to draft claims.